**Closing out or redirecting work built on a mistaken premise**

Suppose Claude started a task in your Claude Code project and the session guessed wrong about what you wanted. You can end that work by marking the thread resolved, an option in the thread's menu, or you can keep it and send corrected directions. Any branch or pull request it produced stays on GitHub, so removing those is up to you. Both routes begin by opening the thread from the project's **Threads** tab. This applies to Projects, a public beta available on the Pro, Max, Ultra, Team, and Enterprise plans.